Blended acquisition economics is handled in the Attribution PPC & Organic - Automations.app plugin for Claude by putting spend and outcomes on a matching basis. Paid spend is deduplicated and totaled, using the currency and window that apply to the verified first-party outcomes. The skill that performs this calculation, according to the plugin's Claude marketplace listing, is attribution-channel-economics.